**Q: Can I just restore my self-hosted Claude Managed Agents backup straight over the live database? A second database seems like extra work.**

Don't load it over the live one. The restore procedure puts the backup into its own separate database, named `<database>_restored`, where `<database>` is the name of your current database. If the load fails partway, the damage is confined to that second database and your current one is unharmed.

Before loading anything, stop your clients, along with any workers that you launched yourself. Then create the second database and load the backup into it. Later in the restore, the restored database is given your current database's name so that connection settings continue to work.